**I've been using AI for classroom prep for a while and already get decent results. What skill is the final 4D lesson for teachers actually trying to build?**

The skill is owning the process, not the output. That is how the "Tying it all together" lesson in Claude Academy's AI Fluency for K-12 Educators course states it. The process in question is the 4D workflow of Delegation, Description, Discernment, and Diligence applied to a real task with AI. You can see that emphasis in the lesson's exercise, which asks for a record of how you reached your result alongside the result itself. It also closes with a conversation with a colleague whose purpose is sharing processes instead of comparing outputs.